# Review notes: a proposal to speed up a Claude API agent

**The proposal.** An agent on the Messages API looks up a record, pages through a long list, adds up amounts and writes a long explanation. The author suggests switching to a smaller model and lowering effort.

**Comment 1: fix the loop first.** A smaller model or lower effort gives up some accuracy in exchange for speed. Cutting round trips does not touch the model's reasoning, still saves time, and usually costs less too, so it should come first.

**Comment 2: several calls can go.** Every task begins with the same record lookup, so prefetch it. The list is long, so return bigger pages. The run of calls ends in a sum, which is a case for programmatic tool calling, as are runs that end in a filter or a count. Any lookups that are independent can go to subagents on a smaller model.

**Comment 3: shorten the answer.** Output is usually where the time goes. Requesting less of it helps twice, because a shorter answer often brings shorter thinking. If this task needs deep reasoning but only a brief result, use structured outputs for the result and set effort as a separate decision.

**Comment 4: improve what the user sees.** The interface currently stays blank until the end. Stream the reply, and while the model works, display a thinking summary, progress updates or the tool that is running. For long conversations, run compaction, which summarizes the conversation, in the background so that no turn stalls waiting for the summary.